**Letting Claude work with a browser full of tabs**

A freelance translator spends her day in Brave Browser with dictionaries, client glossaries and reference articles open across several windows. She already uses Claude for drafting and wonders whether it could work with the browser directly.

The Claude marketplace on claude.com lists an extension for this, called Brave (AppleScript). Its summary reads "Control Brave Browser tabs, windows, and navigation." The extension allows Claude to interact with Brave Browser in four areas: tab management, navigation, page content reading and browser automation.

For the translator, those areas match her routine of juggling tabs, moving between pages and reading what they contain. To get the extension, she opens its listing at claude.com/marketplace/plugins/brave-applescript and uses the "Add to Claude" link, which opens in a new tab.